A developer for a theater company is feeding pre-rendered stage animation into a session. One of his tools outputs each picture as a single block of memory, while another outputs three separate image planes, and he would like to avoid converting between them.

The Zoom Video SDK for Windows accepts both layouts. `IZoomVideoSDKVideoSender`, the sender that a virtual video source receives, overloads `sendVideoFrame`:

```cpp
virtual ZoomVideoSDKErrors sendVideoFrame(char* frameBuffer,
                                         int width, int height,
                                         int frameLength,
                                         int rotation) = 0;
// Alternative with Y, U, V planes
virtual ZoomVideoSDKErrors sendVideoFrame(char* yBuffer, char* uBuffer, char* vBuffer,
                                         int width, int height,
                                         int frameLength,
                                         int rotation) = 0;
```

The first overload suits the single block, and the second suits the Y, U and V planes. Both also take width, height, frameLength and rotation, and both return `ZoomVideoSDKErrors`. The Zoom plugin's Windows API reference shows the pair.